**Q: We've always updated the system prompt in place when the working directory changes. With preserved thinking, must we stop telling Claude about changes?**

You can still report changes, but append them. On Claude API models with preserved thinking, such as Claude Fable 5.1, rewriting earlier content invalidates the `thinking` blocks that follow it. Remove accidental edits outright, and convert deliberate ones, like yours, to an append-only form.

The principle behind every such form is to treat the transcript as the source of truth. Whatever the model needs to learn later goes at the tail and never gets written into the head. Leave the system prompt as first sent and append a new message stating the change:

```
Primary working directory: /repo/worktrees/x (was /repo)
```